Count the parentheses when writing a Claude request in PHP: the call chain needs just one pair, around the request arguments. Inside that pair go the model (`Model::CLAUDE_OPUS_5_6` for `claude-opus-5-6`), the camel-case `maxTokens: 1000`, and a list of associative arrays with `'role'` and `'content'` keys. The reason there is no earlier pair is that the Anthropic PHP SDK exposes `messages` as a property of the `Client` object, giving the form `$client->messages->create(...)`.

```php
$client = new Client();
$message = $client->messages->create(
    model: Model::CLAUDE_OPUS_5_6,
    maxTokens: 1000,
    messages: [
        ['role' => 'user', 'content' => 'How far away is the Moon?'],
    ],
);
```